The brief for a garden centre's agent reads: find current frost dates online, update the planting-guide repo, and log a Linear issue. The draft config has both web tools switched off and no token for Linear.

That Claude Managed Agents config is under-resourced on two counts. Every action in the job must map to an enabled tool or MCP server, and finding something online needs `web_search` or `web_fetch` turned on in the `agent_toolset_20260401` toolset:

```
configs: [{name: web_fetch, enabled: true}, {name: web_search, enabled: true}]
```

Here `web_search` finds pages and `web_fetch` reads a URL. Under `limited` networking, the sites must also be in `allowed_hosts`.

Second, every MCP server and repo mount needs its credential. Linear takes a vault credential from `vaults.credentials.create()`, and the planting-guide mount takes an `authorization_token`.